### Telling a new file from an overwritten one after a Python Agent SDK write

An application may need to know whether a file write replaced something or added a new file. The Python Agent SDK answers this in the `Write` tool's output: `type` is `"update"` for an overwrite and `"create"` for a new file. To learn whether the person changed the proposed text before accepting it, read `userModified`, which is optional. The written path and text come back as `filePath` and `content`.

```python
def describe_write(output):
    action = "overwrote" if output["type"] == "update" else "created"
    note = " (edited by the user)" if output.get("userModified") else ""
    return f"{action} {output['filePath']}{note}"
```